**Q: New to Claude Code. Yesterday Remote Control said "Claude.ai login expired" and today it said "Claude.ai login was rejected." Are these separate problems?**

They share one meaning: claude.ai no longer accepts the login token that Claude Code saved for you, because the token expired or was revoked. Remote Control renews its short-lived credentials with that saved login, so it disconnects when the token is refused. The full lines look like this:

```text
Remote Control disconnected — Claude.ai login expired — run /login to restore Remote Control
Remote Control disconnected — Claude.ai login expired — run /login, then /remote-control
Remote Control disconnected — Claude.ai login was rejected — run /login, then /remote-control
```

Run `/login`, and follow with `/remote-control` when the line asks for it.